Someone tuning slow queries in a SQL-optimization tool picked a "think harder" option early on, which the app applied as an effort level on one message. Later that message was folded into a summary, and the developer wants to know which level applies now.

On the Claude API, on-demand compaction (beta `compact-2026-09-04`) does not carry over a per-message effort level set within the summarized messages. After the `compaction` block replaces them, turns run at the request's top-level `output_config.effort`. If the request sets none, they run at the model's default. This lasts until a later message sets a level again.

The app should therefore track the user's choice outside the message list. It can then either send that level as `output_config.effort` on requests that carry the block, or set the level again on a later message.